**Running your own programs and Slurm jobs without a sandbox in Claude Science**

When your own programs and Slurm cluster jobs are launched by Claude as ordinary shell commands, with no sandbox limiting them, you're using Claude Science on a machine connected over SSH. This kind of connection also puts two conditions on the computer you connected from: it can't go to sleep while Claude is working, and the Claude desktop app has to stay open the whole time.